`response_format` is the input parameter through which an MCP tool can offer more than one output format, as recommended by the Node/TypeScript guide in the mcp-builder skill of anthropics/skills. It accepts `markdown`, the default, for human-readable output, or `json` for machine-readable output, and is validated with Zod. The guide covers v1 of `@modelcontextprotocol/sdk` and is only for projects already on v1.

```typescript
enum ResponseFormat {
  MARKDOWN = "markdown",
  JSON = "json"
}

const inputSchema = z.object({
  query: z.string(),
  response_format: z.nativeEnum(ResponseFormat)
    .default(ResponseFormat.MARKDOWN)
    .describe("Output format: 'markdown' for human-readable or 'json' for machine-readable")
});
```